An operations manager at a small firm keeps the team's records in Filevine and does much of her drafting in Claude. She is tired of switching between the two and wants to know whether Claude can reach those records itself.

The Filevine plugin answers that need. It is listed in the Claude marketplace at claude.com/marketplace/plugins/filevine-api under the name Filevine. According to the listing, it connects Claude to Filevine through the Filevine API so that Claude can securely access and work with Filevine data and functionality. The API, the programming interface that Filevine exposes, is the route the connection takes.

To set it up, she opens the listing and selects "Add to Claude", which opens in a new tab.